Every time Elise flicks her trackpad in Claude Code's fullscreen rendering, the conversation shoots past the part she wanted to read. Her terminal already amplifies wheel events. Her colleague Ben has the opposite complaint: his terminal sends one wheel event per notch with no amplification, and scrolling crawls.

Both can adjust `CLAUDE_CODE_SCROLL_SPEED`, the mouse wheel scroll multiplier for fullscreen rendering. It accepts any positive value up to 20, fractions below 1 included. Elise slows things down:

```bash
export CLAUDE_CODE_SCROLL_SPEED=0.5
claude
```

Ben sets it to `3`, which matches `vim` on a terminal like his. Neither value has any effect in the JetBrains IDE terminal, where Claude Code uses its own scroll handling and ignores the variable.